**Using Claude Haiku 4.5 with thinking on. Do I need code to remove earlier thinking blocks from the history to save space?**

No such code is needed. On Claude Haiku 4.5, the Claude API automatically strips thinking blocks from previous assistant turns out of the conversation history when you pass them back. The same holds for all Haiku models through Claude Haiku 4.5, Opus models before Claude Opus 4.5, and Sonnet models before Claude Sonnet 4.6.

On these models, a thinking block is generated in a turn's output phase but is not carried forward as input tokens for later turns. This preserves token capacity in the context window for conversation content. Claude Haiku 5.5 differs: the API keeps previous thinking blocks there by default.